# Troubleshooting: MCP tools or skills behave differently after Claude Code 2.1.299

These entries cover changes released in Claude Code 2.1.299 on October 14, 2026. MCP (Model Context Protocol) servers supply tools to Claude Code.

**An MCP server's tools are no longer allowed by an existing rule.**
Allow rules were narrowed to reach only the server they name. The rule `mcp__a` stopped allowing a server called `a__b` or `a_`. Rewrite the rule as `mcp__<server>__*`, using the server's whole normalized name.

**An agent lost tools from an MCP server.**
Agent `tools:` lists were changed the same way and began taking only the named server's tools. A server with `__` in its name has to be listed as `mcp__<whole name>__*`.

**A request is not following an HTTP redirect.**
Requests to claude.ai's connector proxy and to Anthropic-hosted MCP servers stopped following redirects. In cloud sessions and self-hosted runner sessions, MCP requests also stopped following redirects from the session's MCP proxy. Redirects issued by a connector's own server were unaffected.

**A connector negotiates a different protocol version.**
On installs that fetch no flags, MCP connectors in cloud sessions and Remote Control began negotiating MCP protocol version 2026-07-28 by default. The opt-out is:

```
MCP_PROTOCOL_NEGOTIATION=legacy
```

**A skill or command is no longer offered.**
Inspect its file and folder names. Claude Code stopped offering any skill or command whose file or folder name has hidden characters, direction-changing characters, blank-like characters, `<` or `>`. Renaming it brings it back. A `name:` value with such characters is ignored.